**Q: `gateway` provider, `vertex-raw-predict` format, streaming setting never touched. Long replies die. Should I hunt for buffering?**

Look at read timeouts instead. In self-hosted Claude Managed Agents, the `gateway` provider's `streaming` setting is off by default for two formats, `vertex-raw-predict` and `bedrock-invoke`. With the setting untouched, your replies don't stream, and the buffering fix is meant for servers whose replies do.

Raise the read timeouts of the model gateway and of its proxies until they match `limits.model_call_timeout`, which is 20 minutes by default.

If it turns out that someone did enable streaming for that format, the other fix applies: turn off buffering in the gateway, or turn off streaming when you can't.